**Which thinking settings can a config file offer?**

Priya maintains an internal gateway through which several teams call Claude. She wants a dropdown that controls whether and how Claude reasons before it answers, and she needs the full list of choices.

In the beta Messages API (`POST /v1/messages`), the `thinking` parameter configures Claude's thinking. It takes an object whose `type` is one of four values: `enabled`, `disabled`, `between_tools` or `adaptive`.

```json
{"thinking": {"type": "adaptive"}}
```

```json
{"thinking": {"type": "between_tools"}}
```

Priya's dropdown cannot show the same list for every model, because which `type` values are accepted depends on the model. Leaving `thinking` out is also model-dependent, so a "not set" option can behave differently when a team switches models. Her gateway should store the allowed types per model.